A freelance bookkeeper repeats the same small chores on her Mac each morning and wonders whether Claude could carry them out on the machine itself, so that she doesn't have to click through them by hand.

The plugin built for this kind of job is Control your Mac, listed on the Claude marketplace at claude.com/marketplace/plugins/control-your-mac. Its listing sums it up in one line: "Execute AppleScript to automate tasks on macOS." The plugin executes AppleScript commands using `osascript`, and running those commands is how tasks on a macOS system get automated.

To get it, she opens the Control your Mac listing and selects "Add to Claude", which opens in a new tab. She can then try asking Claude to do things on her Mac.